**`roles/claude.user`**

`roles/claude.user` is the IAM role required to use Claude Code with Claude Models on Google Cloud (Anthropic managed), the Claude API run by Anthropic and reached through a Google Cloud project. The role is held on that project. It applies per identity: every Google account and every service account that runs Claude Code must have it, whether a person signs in interactively or a service account supplies the credentials.